A graduate student, Tomás, is trying to reproduce the cost figures of a Claude Academy demo eval recorded in August 2026, and he needs the prices that were in force then. Claude models have separate rates for input and output tokens, each given per million tokens. As listed in August 2026, the three models in that demo were priced as follows.

| Model | Input, per million tokens | Output, per million tokens |
|---|---|---|
| Claude Haiku 4.5 | $1 | $5 |
| Claude Sonnet 5 | $2 | $10 |
| Claude Opus 5 | $5 | $25 |

These figures are dated, so they suit Tomás's purpose of checking the August 2026 arithmetic. When he budgets his own thesis experiments, he should look up the rates that apply today on Claude's pricing page rather than reuse this table.